Support tickets left unresolved beyond 48 hours, along with every ticket of priority High, are named in the report from Anthropic's business-pulse skill (Small Business plugin), next to a count of open tickets. The data comes from a connected Zoho Desk account through `getTicketsMetrics` or `getTickets`, the latter called with `status`, `priority` and `sortBy=recentThread`. One caution applies when more ticket detail is needed: ask for it with `fields`, because `include` is a parameter that `getTickets` does not accept.